**Async tools: Opus only?**

*I heard async tools start at Opus 4.8, so I assume Sonnet and Haiku are out. True?*

No. Claude Opus 4.8 marks the starting point, and newer models in other families are covered too. Async tools on the Messages API, where a slow call gets a `tool_result` with `status: "running"` and its outcome later, work with these model IDs:

- **Haiku:** `claude-haiku-5-5`
- **Sonnet:** `claude-sonnet-5`, `claude-sonnet-5-5`, `claude-sonnet-5-6`
- **Opus:** `claude-opus-4-8`, `claude-opus-5`, `claude-opus-5-5`, `claude-opus-5-6`
- **Fable:** `claude-fable-5`, `claude-fable-5-1`, `claude-fable-5-2`
- **Mythos:** `claude-mythos-5`, `claude-mythos-5-1`, `claude-mythos-5-2`

Older models return a 400 error for such requests. For a model newer than this list, read `capabilities.async_tools.supported` from the Models API on the Claude API.